**Managed marketplace entries and same-name entries in Claude Code**

A managed marketplace entry, one set under `extraKnownMarketplaces` in Claude Code managed settings, wins over any lower-precedence entry that has the same name. The managed entry replaces the other one completely. Claude Code does not merge their fields, so a value such as `autoUpdate` in the lower-precedence entry is not carried into the managed one.